**Marking a takeover point while text is still arriving**

Displaying text as it arrives and indicating where a different model stepped in can both be done within one Claude API response. A support assistant, for example, could render the reply live and place a marker at the spot where another model takes over. The application gets both behaviors by streaming the response while using server-side fallback, the form of fallback to another model that takes place on the server.